A logistics company had Claude classify thousands of delivery notes in the background. The job reports that it has ended, and the developer now needs to get the answers into the Java dispatch system.

For the Message Batches API, which processes Messages API requests asynchronously, the Java SDK delivers output through `client.messages().batches().resultsStreaming(batch.id())`. It returns a `StreamResponse<MessageBatchIndividualResponse>`, where each item is the result of one request. Opening it in a try-with-resources block closes the stream when the block finishes.

```java
import com.anthropic.core.http.StreamResponse;
import com.anthropic.models.messages.batches.MessageBatchIndividualResponse;

try (StreamResponse<MessageBatchIndividualResponse> results =
        client.messages().batches().resultsStreaming(batch.id())) {
    results.stream().forEach(response -> {
        String id = response.customId();
        System.out.println("Got result for note " + id);
    });
}
```

Since results come in any order, `response.customId()` is what ties each one to its delivery note.